Just under six weeks is how long Kostiantyn Vlasenko said he needed to get from a first idea to a full-featured app ready for the App Store. By the time Anthropic profiled him on May 1, 2026, the product was available on the Apple App Store with hundreds of users, and it ran on an architecture of 15+ specialized subagents that he had built and was orchestrating himself. That product was the stress management app Respiro.